To say which agent runs and where it runs, the daily-brief quickstart for Claude Managed Agents (in anthropics/claude-quickstarts) uses relative paths to other files. The agent comes from `./agent.md` and the environment from `./environment.yaml`. Although the second field is called `environment_id`, the value written there is a file path:

```yaml
agent: ./agent.md
environment_id: ./environment.yaml
```

These two lines sit in the YAML frontmatter of `deployment.md`, directly under `name: Daily brief`, which gives the deployment its name.